`route_key` is the variable that holds the model's chosen route in the `route` function of the December 2024 Claude Cookbook notebook "Basic workflows", a Python sample that is not production code. The text of the `selection` tag is extracted, stripped of surrounding whitespace and lowercased, then used directly as a dictionary key:

```python
route_key = extract_xml(route_response, "selection").strip().lower()
selected_prompt = routes[route_key]
```

Because the value is always lowercased before the lookup, the keys of `routes`, the dictionary that maps route names to specialized prompts, need to be lowercase to match.